**Making every `ant` call reach your own server**

Exporting variables once doesn't help in a shell that discards them after each command: the next `ant` CLI call goes to the hosted service, not to your self-hosted Claude Managed Agents server. Repeat the settings with every invocation, from the `compose` directory that holds `.env`:

```bash
export ANTHROPIC_BASE_URL=http://127.0.0.1:8400
export ANTHROPIC_API_KEY=$(grep '^CMA_SERVER__API_KEY=' .env | cut -d= -f2)
ant apply --yes quickstart-agent.md
```

Here `quickstart-agent.md` is an agent definition file. Both `ANTHROPIC_BASE_URL` and `ANTHROPIC_API_KEY` are needed, and the key is the server API key, not your Claude API key.